**Rate limit data sources in the Anthropic Terraform provider: Google Cloud, AWS, or both?**

Of those two, only Google Cloud. The `anthropic_rate_limits` and `anthropic_workspace_rate_limits` data sources are usable on Claude Models on Google Cloud (Anthropic managed), and neither is listed as usable on Claude Platform on AWS.

One resource follows the same split: `anthropic_beta_deployment`, the scheduled deployment for Claude Managed Agents, which calls a beta API. Those three types are the whole difference between the two platforms' lists. Everything the provider supports on Claude Platform on AWS, such as `anthropic_workspace`, `anthropic_beta_agent`, `anthropic_skill` and the `anthropic_models` data source, is also supported on the Google Cloud platform. A module shared across both clouds should keep the three Google Cloud extras out of its AWS configuration.